No second call is needed to learn what a Claude Tag Bundle lists as writable and what it lists as read-only. Given the Bundle ID, the Claude Tag API (beta, Claude Enterprise organizations only) answers with both GitHub repository lists together. In the Python SDK the write access list arrives as `result.repositories`, the read-only list as `result.read_only_repositories`, and the method that fetches them is `repositories.retrieve`:

```python
client = anthropic.Anthropic()

result = client.beta.organization.claude_tag.bundles.repositories.retrieve(
    "capp_011CZkZjLP1cWxj5EtMmdgbq"
)

print(result.repositories)
print(result.read_only_repositories)
```